Samir, a bioinformatics researcher on the Claude Max plan, used up his weekly allotment for Fable on a Thursday. He had been planning to shelve his Claude Code work until the reset, though he would prefer to stay on his plan and continue.

Enabling usage credits lets a subscriber keep using Claude with their plan after reaching a limit. The limits they carry a person past depend on the plan:

- **Pro:** the five-hour session limit or the weekly limit.
- **Max:** the five-hour session limit, the general weekly limit, or the separate weekly limit for Fable.
- **Ultra:** the general weekly limit or the separate weekly limit for Fable.

Samir's Fable limit on Max is covered. The monthly API credits included with Max and Ultra plans can't be used for usage credits.